**Q: I thought `x-api-key` was always mandatory. Which headers does the Claude Compliance API's user listing actually take?**

For `GET /v1/compliance/organizations/{org_uuid}/users`, the List organization users endpoint, two headers are defined. `anthropic-version` is a string, and `x-api-key` is an optional string. So on this endpoint `x-api-key` is the optional one, while `anthropic-version` is not marked optional.

This request leaves out `x-api-key` and passes the compliance API key in an `Authorization` header as a Bearer token instead:

```bash
curl https://api.anthropic.com/v1/compliance/organizations/$ORG_UUID/users \
    -H 'anthropic-version: 2026-10-21' \
    -H "Authorization: Bearer $ANTHROPIC_COMPLIANCE_API_KEY"
```

The `anthropic-version` value in that call is `2026-10-21`.